**Knowing when the last page has arrived**

A developer writes one generic pager for an admin reporting app on Claude Platform's Compliance API. It handles groups and projects well, but on session lists it crashes looking for a "more results" flag that is not in the response.

Compliance API endpoints that paginate with an opaque `page` token signal the end in one of two ways. On the directory and project endpoints, the walk is over when `has_more` is `false`. The session endpoints, which cover local sessions, remote sessions and session messages, return no `has_more` field. There the walk is over when `next_page` is `null`.

The pager therefore needs a stop rule per endpoint family: check `has_more` where it exists, and check for a `null` `next_page` on session endpoints. Until the stop condition is met, it sends the previous response's `next_page` unchanged as `page`.